**Making a usage limit last through routine work**

An office manager uses Claude Cowork all day for reformatting lists and drafting short notices, then finds little usage left for the quarterly budget review. He has started postponing small jobs to save room.

The effort setting in Claude Chat and Cowork addresses this directly. Effort governs how thoroughly Claude works through a task before replying, and that work is measured in tokens, the small units of text that make up the usage limit on claude.ai. Lower effort consumes fewer tokens, so each task spends less of the limit. Higher effort consumes more tokens, spends more of the limit and takes longer to produce an answer.

He can run the lists and notices at a lower effort level, then raise effort for the budget review, where additional thinking and checking justify the larger draw.